Two cases in a Claude API eval can both score zero for unrelated reasons: in one the model tried and failed, and in the other it declined. Adding those zeros together hides which of the two happened. Filing the declined case as an error is also wrong, because it is an outcome to be graded. The correct handling is a dedicated refusal metric, tracked apart from capability failures.